Outside illustrators drop into a children's book publisher's Slack channel as guests. An editor long ago restricted Claude there for times when a guest is present. The developer now writing Terraform for the channel is unsure how to express that rule and is tempted to skip it.

Skipping it removes it. The rule is Claude Tag's `guest_policy` setting, one of five settings that a Terraform apply clears when they are left out of `settings`. Clearing a stored `restrict` can let Claude answer while a Slack guest is in the channel, and the stored value can't be recovered.

Pasting the API's version isn't the answer either: `guest_policy` is an object in the Claude Tag API (beta, Claude Enterprise organizations only) and takes a different form in Terraform. The developer looks up `anthropic_beta_claude_tag_slack_channel` in the Terraform Registry docs for `anthropics/anthropic` and declares `guest_policy` in the form listed there.